**Plugin dependency errors in Claude Code**

Dependency errors affect Claude Code plugins that declare dependencies on other plugins. When a dependency can't be satisfied, the plugin either fails to install or installs and stays disabled. Most of these messages reach you at one of two moments. During install, the refusal comes back as the install's error message. When the plugin loads, the problem is shown on the **Errors** tab of the `/plugin` panel.